**What ends a hold**

To hold a wait call is to leave Claude's call to the `wait` tool unanswered for a while, as part of async tools on the Claude API. The earliest of three events ends the hold:

1. A running call has a result to send.
2. The user sends a message.
3. The time limit passes.

Skip the hold when no call is running, since nothing could arrive. Skip it too when the response calls another tool.